# Which request shape for Claude on Google Cloud: Google managed or Anthropic managed?

Google Cloud offers two routes for creating a message with the Claude Messages API, called Google managed and Anthropic managed. Their endpoints and request shapes differ, so write the request for the route you are using. The comparison below uses Claude Opus 5.5 (`claude-opus-5-5`).

| | Google managed | Anthropic managed |
|---|---|---|
| Host | `aiplatform.googleapis.com` | `claude.googleapis.com` |
| End of path | `:rawPredict` | `/invoke/v1/messages` |
| Model ID | In the URL | `model` in the body |
| API version | `anthropic_version` in the body | `anthropic-version` header |

**If you use Google managed**, POST to this address:

```
https://aiplatform.googleapis.com/v1/projects/$ANTHROPIC_VERTEX_PROJECT_ID/locations/global/publishers/anthropic/models/claude-opus-5-5:rawPredict
```

Reading left to right, it names your project, the `global` location, `anthropic` as the publisher, the model and the `:rawPredict` method. Leave `model` out of the JSON, and add `"anthropic_version": "2026-10-21"` to it.

**If you use Anthropic managed**, POST to this address:

```
https://claude.googleapis.com/v1/projects/$ANTHROPIC_GOOGLE_CLOUD_PROJECT/locations/global/workspaces/$ANTHROPIC_GOOGLE_CLOUD_WORKSPACE_ID/invoke/v1/messages
```

No model appears in this path. Put `"model": "claude-opus-5-5"` in the JSON and send the header `anthropic-version: 2026-10-21`.

Authentication does not separate the two routes. Anthropic's examples for both obtain a bearer token from gcloud application-default credentials and send it the same way:

```bash
-H "Authorization: Bearer $(gcloud auth application-default print-access-token)"
```